**Our agent has tools that send email and write to a database. If the preserved thinking migration replays my sessions, could those tools fire again?**

No tool runs during a replay. `/claude-api preserved-thinking-migration`, the `claude-api` skill subcommand in Claude Code that finds history edits invalidating `thinking` blocks, sets `tool_choice` to `none` on every replay and requests only a few output tokens. The requests themselves are still real. Both the replays and the test requests go to the Claude Messages API and are billed at the model's normal rates. Nothing is sent by surprise, because the skill states the cost and asks for your approval beforehand.